`references/skill-creator-original.md` is a reference file bundled with the skill-development skill in the plugin-dev plugin (GitHub repository anthropics/claude-plugins-official). It holds the full original skill-creator content. The skill's SKILL.md lists it under "Reference Files" as the place to find the complete skill-creator methodology. Files in a skill's `references/` directory are documentation meant to be loaded into Claude's context as needed.